**Troubleshooting: a Compliance API session transcript looks incomplete**

Session transcripts from the Compliance API come in two kinds: local (sessions on users' machines) and remote (sessions in the cloud). The gaps below are expected behavior.

*A tool's input or output stops partway.* By default, each `tool_use` input and each `text` entry within a `tool_result` is cut at 10,000 bytes. You can request more, up to about 1 MiB for each one. The limits are identical for local and remote sessions.

*The text `[image content not shown]` appears.* This is how a local transcript represents non-text content. Every image, PDF, or other binary or structured block is swapped for a placeholder `text` block whose `truncated` field is `true`.

*An image left no trace at all.* Remote transcripts omit non-text blocks. Neither kind of transcript ever returns raw file bytes.

*Thinking blocks are missing.* They are excluded from both local and remote transcripts.

*No token counts, cost, or latency figures are present.* Transcripts carry none of the three. For token usage and cost, query the Claude Enterprise Analytics API.

*A remote conversation seems to skip a step.* Remote transcripts do not contain every message that Claude received. A related caution applies to attribution: some messages with the `user` role in a remote transcript were not written by a person.

*A local transcript does not show what changed on the laptop.* Local transcripts hold user prompts, assistant text, and tool calls with their results. Together these show what Claude was asked to do and what it returned. They are not a record of what occurred on the device.